**Briefing: reported results and stated plans for Zendesk custom agents**

*Subject:* Zendesk's custom agents, which are Claude-powered AI agents that Zendesk customers build for their own service work. All figures come from Anthropic's Zendesk case study, and results are listed separately from plans.

**Results reported so far**

- Across customers running custom agents, automated resolution went up by as much as 10%.
- Human handle times for those customers fell by up to 80%.
- One customer, which handles more than 14 million service requests a year, automated duplicate merging at 99% accuracy in its pilot.

**Plans and projections at the time of the case study**

- General availability was planned for Zendesk's AI Summit in November.
- Abhinay Kathuria, Director of AI/ML at Zendesk, said that four or five customers were going to run 20 million tickets through the agents every year.
- Zendesk planned next to offer more specialized agents built for specific industries and types of work.

**Long-term goal**

Zendesk calls its long-term goal an Autonomous Service Workforce. In that model, AI handles 80% or more of customer and employee requests, and people handle the rest with help from AI. This 80% is a target, distinct from the reduction of up to 80% in handle times.

**Leadership view**

Shashi Upadhyay, President of Product, Engineering and AI at Zendesk, said that the era of generic, one-size-fits-all AI agents is over and that the best agents are specialists grounded in the work, industry and business they serve. Upadhyay added: "Our custom agents powered by Claude are taking on more complex work, earning trust, and driving more measurable impact for our customers."